**How much to reason, and when**

How many days are in a week? A one-fact question like that gets little or no reasoning from Claude Opus 5.6, while a tricky bug gets reasoning at length, and a single Messages API setting covers both cases. That setting is adaptive thinking, passed to `client.messages.create` in the Python SDK:

```python
thinking={"type": "adaptive"}
```

Reasoning is not confined to the start of a reply either. In a task that uses tools, Claude can think again once each result arrives, a behavior named interleaved thinking.